A university lecturer preparing a class on web agents wants to show students which parts of Anthropic's browser automation example borrowed from an existing open project, and what was changed afterward. The browser-use-demo quickstart in the anthropics/claude-quickstarts GitHub repository keeps that record in `browser-use-demo/CHANGELOG.md`, titled "Modifications to Microsoft Playwright Source". The file tracks all modifications made to files derived from or inspired by Microsoft Playwright source code. Playwright is the tool on which the demo builds its browser automation with Claude.

Three files are covered:

- `browser_use_demo/browser_tool_utils/browser_dom_script.js`
- `browser_use_demo/browser_tool_utils/browser_element_script.js`
- `browser_use_demo/tools/browser.py`

Each file's entry names its original source and gives the date and nature of each change. The lecturer can trace `tools/browser.py` through dated entries that run from 9/23/25 to 9/29/26.